"Clear," as Anthropic's "Building with the Claude API" course uses the word for prompts to Claude, has three parts. The prompt uses simple language that anyone can understand. It states exactly what the writer wants without beating around the bush. It also leads with a straightforward statement of Claude's task, so the job appears at the start of the request.